"Do you want deterministic REST API automation, AI-agent MCP tooling, or a hybrid of both?" is the question that the Zoom plugin's example `zoom-general` router (knowledge-work-plugins repository) raises when a query triggers its MCP and REST signals together. A second question, "Do you need SDK embed behavior, API resource automation, or event ingestion?", is raised when no specialized skill is chosen and `zoom-general` remains primary. The function `routeComplexQuery` returns these questions in the `needsClarification` field of its result.